**Before and after: how Claude Code reported limits and gaps in July 2026**

Several Claude Code releases changed what a user saw on hitting a limit or leaving a setting blank. Each entry below compares the old and new behavior.

**`/usage` under rate limiting.** The command displays usage bars fetched from a usage endpoint. When that endpoint was rate-limited, users used to get an error screen. Version 2.1.208 (July 14, 2026) showed the last-known bars instead and attached an "as of" note. Read the note to judge how current the figures are.

**An MCP server with an empty URL.** The `/mcp` command had flagged this case as a config error. From 2.1.208 the server appeared as "not configured."

**An oversized memory index.** MEMORY.md serves as the memory index and has a read limit. A write that left it above the limit once ended in silent truncation. Version 2.1.210 (July 14, 2026) replaced that with an explicit error. One day later, 2.1.211 (July 15, 2026) corrected what the over-limit warning counted: only loaded content, without frontmatter or HTML comments. Trimming those two parts therefore does not lower the measured size.

**Requests to admins.** The `/usage-credits` command can send a request to organization admins. Version 2.1.211 changed it to ask for confirmation first, so the request went out only after the user agreed.

Two of these changes replaced an error with more useful information, one turned a silent loss into an error, and one added a confirmation step.